Not all agent-written code in self-hosted Claude Managed Agents stays inside a sandbox. Some scripts that an agent writes execute within the process of `cma-server`, the server you operate. An operator should examine how this works during a security review, because it is active without anyone turning it on. The default-enabled feature behind these scripts is dynamic workflows.